Portable file paths and values from the user's environment both reach a Cowork plugin's MCP configuration through the same mechanism. A path such as `"${CLAUDE_PLUGIN_ROOT}/servers/server.js"` resolves against the plugin directory, which is why the create-cowork-plugin skill from Anthropic tells authors always to use that variable. A header such as `"Bearer ${API_TOKEN}"` takes a user environment variable, and every variable a plugin requires belongs in its README. The mechanism is environment variable expansion with `${VAR_NAME}` syntax, supported by all MCP configs.